A lab-data app lets Claude analyze instrument exports in a sandbox. The developer configured it with `code_execution_20250522`, and he now wants shell commands and file handling, which he has been faking with Python snippets.

That version of the Claude API code execution tool is legacy and supports only Python. Later versions each brought something new:

- `code_execution_20250825` adds Bash and file operations.
- `code_execution_20260120` adds programmatic tool calling from within the sandbox.
- `code_execution_20260521` discloses the per-cell time limit in the tool description.

For shell and file work, he changes the tool's `type` in the `tools` array to `code_execution_20250825`. If he later wants sandbox code to call his other tools, `code_execution_20260120` is the version that introduced that. The three dated versions listed here run on Anthropic's infrastructure and require no beta header.